Someone who wants to audit a Google Tag Manager setup, build changes to it and publish them while working in Claude can find a plugin for that job in the claude.com plugin marketplace. It appears under the Marketing category and the APIs category, and its developer is Markifact. The plugin's name combines the product it works with and its maker: Google Tag Manager by Markifact.